Three usage fields, `service_tier`, `inference_geo` and `speed`, have a fixed origin in a streamed Claude API response under the server-side fallback beta: all come from `message_start`. They therefore describe the attempt that opened the stream. If the requested model refuses partway through and a fallback model continues, the values refer to the requested model's attempt. If the refusal came before any output, the fallback model opened the stream, and the values refer to its attempt.